# Decision guide: the four paths of build-mcp-server

The `build-mcp-server` skill belongs to `mcp-server-dev`, a plugin in Anthropic's `anthropics/claude-plugins-official` GitHub repository. After questioning a developer about a planned MCP server, it recommends one of four paths. This guide lists each path with the situation it fits and the skill that carries it out.

**The server wraps a cloud API.** The default recommendation for anything of this kind is a remote streamable-HTTP server. No handoff takes place, because `build-mcp-server` scaffolds it inline.

**The server needs interactive UI in the conversation.** This is the MCP app path, and it is handed to `build-mcp-app`. That skill adds widgets such as forms, pickers and confirm dialogs, which render inline in chat. It can be used on a remote server or on an MCPB bundle.

**The server must touch the local machine.** The MCPB path goes to `build-mcpb`, the skill intended for such servers. It takes a local stdio server and packages it together with its runtime, so users can install the result even if they have neither Node nor Python.

**A local prototype is what is wanted.** The fourth path is a local stdio prototype. Like the remote server, it is scaffolded inline by `build-mcp-server`, and it includes an MCPB upgrade note.

Of the four paths, then, two are scaffolded by the entry skill itself and two are passed to a specialized skill.